Moving forward through a Workspace's member list in the Claude API works by naming an object and asking for the page that directly follows it. The object's ID, sent as a string in the query, acts as the pagination cursor. On the beta List Workspace Members endpoint (`GET /v1/organizations/workspaces/{workspace_id}/members`), this forward cursor is the optional parameter `after_id`, and a response's `last_id` is a value suited to it.